**Q: Someone shared a legal skill they built and I'd like to try it with Claude for Legal, but I'm wary of installing something unvetted. Is there any check before it goes in?**

A: There is. In Anthropic's Claude for Legal repository, you test a community skill in your environment with `/legal-builder-hub:skill-installer`. Before installing, the hub runs `/legal-builder-hub:skills-qa` against every skill. That check scores the skill against the Legal Skill Design Framework, which consists of nine design parameters, three legal failure modes and a trust-surface check. Any skill that fails is rejected.